An end-to-end test for a school-timetable generator is flaky. It waits for the Claude agent to stop working, immediately asks for the files and sometimes finds no timetable. Running the same check by hand a moment later shows the file.

The cause can be timing. In Claude Managed Agents (beta), a session is one run of an agent, and its output files can take a few seconds to be listed after the session goes idle. An absent file at that moment may just not be listed yet. The fix is to wait briefly and repeat the listing before failing the test. With the Anthropic Go SDK, this is the call to repeat:

```go
files := client.Beta.Files.ListAutoPaging(ctx, anthropic.BetaFileListParams{
    ScopeID: anthropic.String(session.ID),
    Betas:   []anthropic.AnthropicBeta{anthropic.AnthropicBetaManagedAgents2026_04_01},
})
```